**Do I have to set up vaults and a memory store before I can schedule a Claude agent? It feels like a lot of prerequisites.**

No, both are optional. A scheduled deployment in Claude Managed Agents (beta), which starts agent sessions on a cron schedule, needs an agent configuration, an environment configuration and a `schedule` (spelled `Schedule` in the C# and Go SDKs). It also needs at least one initial event to start each session's work.

Four things can be added when the job calls for them: files, GitHub, memory stores and vaults. One condition applies to the first two: `file` and `github_repository` resources require a cloud environment, so a deployment that targets a self-hosted environment can't use them.